Swapping only the model name in an existing agent leaves four things tuned for the wrong model: the system prompt, the skills, the harness, and the effort level. If they were made for Claude Opus 5.5 or Claude Fable 5.1, moving to Claude Fable 5.2 means reviewing the first three, because the newer model acts differently in several respects. The fourth, effort, sets how much the model thinks and how many tokens it spends. It gets a fresh effort sweep, a comparison of levels on your evals, in place of the old value.